# Hooks in the Claude Agent SDK for TypeScript: changes in 0.3.328 through 0.3.335

A hook is a handler that Claude Code runs when a named event occurs. Several 0.3.x releases of the TypeScript SDK widened the set of events and changed what follows when a hook rewrites, defers or fails.

## New events

Version 0.3.332 introduced `PreSkillShellCommand` together with its input and output types. Version 0.3.335 followed with the `Interrupt` event and the `InterruptHookInput` type.

## Rewritten commands

A `PermissionRequest` hook can rewrite a shell command. Version 0.3.328 gave the sandbox decision to the rewrite's own permission check. As a result, a rewrite that is excluded from the sandbox runs outside it. The `canUseTool` callback was not changed.

## Deferred calls

A hook can also defer a tool call, and `resume` or `continue` may then run that call. Version 0.3.328 added `CLAUDE_CODE_DISABLE_DEFERRED_TOOL_RESUME` to stop this. The variable belongs in the SDK's `env` option, since settings can't set it.

## Failing hooks

Two additions cover two kinds of failure. A hook may load and then fail when called: for `mcp_tool` hooks, version 0.3.328 added `onFailure` to the `Settings` type. With the value below, a failed hook call blocks the action that the hook guards:

```ts
onFailure: "block"
```

Hooks may also fail to load at all. For hooks in managed settings, version 0.3.329 added a `system/informational` warning tagged `managed_hooks_not_loaded`, which a host app can watch for in the session's messages.